**File too large (413) and Storage limit exceeded (400)**

File too large and Storage limit exceeded are the two Files API errors tied to storage limits, and they use different status codes. File too large is a 413 that appears when one file exceeds 500 MB. Storage limit exceeded is a 400 that appears when the organization has reached its 1 TB total storage limit.